Channel managers are a Claude Tag (Claude in Slack) feature of the Enterprise plan. A channel manager sets a channel's default model, repositories, connections, and plugins, working from that channel's Configure page on claude.ai. Two kinds of people can name channel managers for a channel: an Owner, or a Claude Tag admin whose role also sets **Identity & Access** to **Can manage**.